**Q: Some targets we look at don't break out revenue by business unit. How does the revenue part of the S&P Global Corp Dev tear sheet handle that?**

The Revenue Mix & Customer Profile section allows for it. In the S&P Global tear-sheet skill from Anthropic's financial-services repository, this part of the Corporate Development (Corp Dev) tear sheet has two pieces. The first is a revenue-by-segment table, included if segment data is available, with these columns:

```
| Segment | Revenue ($M) | % of Total | YoY Growth |
```

YoY stands for year-over-year. The second piece is a qualitative customer analysis of 2-3 sentences. It normally goes below the table as context, and it takes the table's place when segments aren't available.